**Picking a host for self-hosted Claude Managed Agents with Docker Compose**

Choose a machine with nothing on it that needs protecting when you start self-hosted Claude Managed Agents through Docker Compose. The reason lies in where an agent's actions take place. Workers give each session its own sandbox container, and these containers sit on the host that runs Docker. That host is therefore where the agent tools execute.